**The `sshClientPath` setting in Claude Desktop**

`sshClientPath` pins the OpenSSH installation that Claude Desktop uses for SSH remote sessions. Its value is the absolute path of the `ssh` program. The setting is available in Claude Desktop 1.46388.1 or later. Before setting it for Windows devices, an administrator should first check which clients can be named there.